`user.interrupt` has no effect on a Claude Managed Agents session that is paused at its budget (`stop_reason: budget_reached`). The request is accepted, yet the event is ignored: it is never persisted and it changes nothing. If an outcome, the rubric-graded iterate loop started by `user.define_outcome`, is active, it is not marked as interrupted either.